App Attest authentication, chosen with `.appAttest` in the beta Claude for Foundation Models Swift package, has two conditions. First, the app must send its requests to the Claude API at `api.anthropic.com`. Second, it needs a physical device, because neither the Simulator nor hardware lacking a Secure Enclave can perform App Attest. The practical split is `.apiKey` while iterating in the Simulator and `.appAttest` once the app runs on a device.